A wealth management director has a handful of excellent advisors and far more clients than they can see. She would like smaller accounts to receive proposals built around their own circumstances too.

Anthropic's financial services guide to building autonomous AI agents notes that not every client gets access to a firm's best advisors, and says AI agents help deliver institutional-quality advice at scale. One use it describes is personalized investment strategies, which combine market analysis with individual client circumstances.

Claude agents integrate three inputs to generate customized proposals: client data from CRM systems, market feeds via AWS Data Exchange, and macroeconomic indicators. The system explains complex concepts in accessible language. It also automatically generates client-ready reports that contain clear reasoning, backtested performance and risk scenarios.